`client.beta().sessions().resources().delete()` is the Java and Rust method for removing a file from a Claude Managed Agents session (beta), and it maps to `DELETE /v1/sessions/{session_id}/resources/{resource_id}`. Go and C# expose the call as `client.Beta.Sessions.Resources.Delete()`, PHP as `$client->beta->sessions->resources->delete()`, and Python, TypeScript and Ruby as `client.beta.sessions.resources.delete()`. The file is identified by its resource ID, returned when it was added or listed. Python takes that ID positionally and the session as a keyword:

```python
client.beta.sessions.resources.delete(resource.id, session_id=session.id)
```